**Q: We have older code that used the SDK entrypoint in Claude Code, and it's gone after an upgrade. What happened, and where are we supposed to go?**

The legacy SDK entrypoint was removed in Claude Code 2.0.25. Anthropic's changelog for that version asked users to migrate to this package for future SDK updates:

```
@anthropic-ai/claude-agent-sdk
```

The entry links to a migration guide at https://platform.claude.com/docs/en/agent-sdk/migration-guide. The new package name reflects an earlier change: Claude Code 2.0.0 announced that the Claude Code SDK is now the Claude Agent SDK, and 2.0.25 then took out the old entrypoint.